Two programs at Wen's online bookshop need to talk: an order-processing service and a Model Context Protocol (MCP) server that exposes stock tools. No employee sits behind the order service, so Wen cannot see who would click an approval button when it connects.

Nobody has to. The MCP authorization extension called OAuth Client Credentials provides machine-to-machine authentication. It uses the OAuth 2.0 client credentials flow and requires no user interaction at all, so the order service can authenticate without a person taking part. The extension is one of the official ones in the modelcontextprotocol/ext-auth repository on GitHub, where Wen can read its specification. One condition applies: the MCP client inside the order service has to support OAuth Client Credentials explicitly, since MCP authorization extensions are never active by default.